The `dpa-review` skill in Anthropic's claude-for-legal repository draws a line between two activities. Reviewing a Data Processing Agreement (DPA) is research. Signing the DPA, or instructing someone to countersign on the company's behalf, is the consequential act, and the skill places a gate in front of it. That gate reaches further than a direct signature: it also applies to returning an executed version, consenting to automatic execution on a counterparty platform, and instructing a signatory to execute.